# Tutorial: writing the action layer of a custom desktop in Python

Anthropic's reference implementation for computer use, `computer-use-demo` in the `anthropics/claude-quickstarts` repository, ships with all the parts Claude needs to operate a computer. Teams that build their own setup need a virtualized or containerized environment, an implementation of the tool's actions, an agent loop that talks to the Claude API and runs the `tool_use` results, and an API or UI through which a user starts that loop. This tutorial covers the second part for `computer_toolset_20260801`.

**Step 1: look at what arrives.** Every action is a member tool, named in a block like this three-click downward scroll:

```json
{
  "type": "tool_use",
  "id": "toolu_01Yc5h8UmZ2xNv4qA7bP9fRd",
  "name": "scroll",
  "toolset_name": "computer",
  "input": {
    "coordinate": [500, 400],
    "scroll_direction": "down",
    "scroll_amount": 3
  }
}
```

**Step 2: handle members by name.** Here `desktop` stands for your own automation code.

```python
def handle(name, tool_input, desktop):
    match name:
        case "key":  # {"text": "Tab", "repeat": 4} presses Tab four times
            for _ in range(tool_input.get("repeat", 1)):
                desktop.press(tool_input["text"])
            return "pressed"
        case "cursor_position":  # input is {}
            x, y = desktop.cursor_in_screenshot_pixels()
            return f"X={x}, Y={y}"
        case "zoom":  # {"region": [100, 200, 400, 350]}
            return desktop.capture_region(tool_input["region"])
```

The `cursor_position` answer is short text such as `X=512, Y=384`, measured in screenshot pixels. A `zoom` call asks for the given region at full resolution and is answered with an image.

**Step 3: withhold what you skip.** If region capture isn't implemented, drop the `zoom` branch and put `"configs": {"zoom": {"enabled": false}}` on the toolset entry. That same entry can carry `"cache_control": {"type": "ephemeral"}`, which places a prompt caching breakpoint at the toolset definition.